# How to send a gateway token and a Claude API key together

Some deployments place a gateway in front of the Claude API. The gateway checks its own token, and the API behind it checks an API key. With the C# v12, Go v1 and Java v2 SDKs, setting both an API key and an authentication token on the client was enough, because each travelled in a separate header.

That stops working in the SDKs for API version `2026-10-21` (C# v13, Go v2, Java v3), where key and token share a header and a client has one credential. A Java builder with both `apiKey` and `authToken`, for instance, throws an `IllegalStateException` from `build()`. The replacement is to send the key as an ordinary `X-Api-Key` header.

## 1. Configure the client

In **C#**, keep `AuthToken` for the gateway token and add `X-Api-Key` through `ExtraHeaders`.

In **Go**, keep `option.WithAuthToken` and add the key with `option.WithHeader`:

```go
client := anthropic.NewClient(
	option.WithAuthToken(gatewayToken),
	option.WithHeader("X-Api-Key", apiKey),
)
```

In **Java**, write both headers directly:

```java
AnthropicClient client = AnthropicOkHttpClient.builder()
    .putHeader("Authorization", "Bearer " + gatewayToken)
    .putHeader("X-Api-Key", apiKey)
    .build();
```

## 2. Configure the gateway

Have the gateway strip its `Authorization` header before passing the request on. The Claude API expects a single credential on each request, and once the gateway token is removed, the API key is the one that remains.